The Claude Messages API stream event types are `message_start`, `content_block_start`, `content_block_delta`, `content_block_stop`, `message_delta` and `message_stop`. The three `message_` events concern the message as a whole, while the three `content_block_` events concern one piece of content, such as text or a `tool_use` block. In the TypeScript SDK, the name appears as `event.type`.

```typescript
// stream comes from client.messages.stream({...})
for await (const event of stream) {
  console.log(event.type);
}
```